**Q: My Skilljar login was an old email and my Claude account uses a new one. Support can just merge the two so my history lands in Claude Academy, right?**

They can't. The import from anthropic.skilljar.com into Claude Academy works only when the Skilljar email and the Claude account email match, and history can't be merged across different emails.

You have two ways forward. One is to create a free Claude account with your old Skilljar email and run the import there, before anthropic.skilljar.com closes in early December. The other is to keep using your current Claude account and pass the course quizzes in Claude Academy to earn the completion badges again.